**The `id` path parameter of Remove Slack Channel**

`id` is the path parameter of the Claude API's beta Remove Slack Channel endpoint for Claude Tag. It is a string, and it holds the identifier of the Slack channel to remove. Channel identifiers start with `slch_`. The value fills the last segment of the URL:

```
DELETE /v1/organizations/claude_tag/slack_channels/{id}
```